**Half my Etsy listings have no colour or occasion filled in, and a few are sitting in the wrong category. Can Claude's Etsy bulk-editing plugin sort that out without me opening each one?**

Yes. The Bulk Edit Listings for Etsy plugin in the Claude marketplace has a skill for this called bulk-edit-attributes. It sets the category, colour, occasion or holiday on many Etsy listings at once. Both of your problems match what the skill is meant for: filling in attributes in bulk and moving listings to another category. The change comes with a preview and an approval step, so you look over the planned edit and approve it.